An interior-design studio would like to try a bolder reorganization of its assistant's client-style notes, provided a bad result can be thrown away without harming the notes in use today.

Dreams fit that experiment. A dream is a Claude Managed Agents job, in research preview on the Claude API, that reads a memory store and past sessions and writes a separate output store. It never deletes or modifies its inputs, so the original notes and transcripts stay as they were.

Once `status` is `completed`, the `memory_store` entry in `outputs` references a fully populated store. Nothing is special about it: it is an ordinary memory store in your workspace. Look through it with the Memory Stores API or in the Claude Console. If the designers dislike how the preferences were merged, discard the result by deleting that memory store or archiving it, and keep using the input store.